OpenTelemetry tool spans for a Claude Managed Agents self-hosted sandbox originate in the SDK environment worker (Python, TypeScript, Go), inside the worker's own process. The API emits none for tools that your sandbox runs. Each work item gets one `anthropic.environment.work` span, and its tool spans sit beneath it. Two conditions must hold before you see them: a tracer provider has been registered in the worker process, and the sandbox can reach your tracing backend.